**Q: My plan is to enable HIPAA on our Claude Enterprise org for a trial week and flip it off again if it's too restrictive. Any reason not to?**

That plan won't work. Enabling HIPAA is a one-way decision: after the Primary Owner accepts the Business Associate Agreement (BAA) and HIPAA is on, the change can't be reversed from organization settings.

It also affects your existing setup. Certain settings across the organization are reset, with some configurations returning to their defaults during the move to a HIPAA-ready state. The onboarding modal and the Implementation Guide, which you can download during the flow, spell out what changes. Because the transition is irreversible, you must review both the BAA and the Implementation Guide before accepting.